**Keeping one Claude conversation out of model improvement**

A Claude Free, Pro or Max user may have Model Improvement switched on in their privacy settings, letting their chats help improve Claude, and still want a particular conversation left out. The feature for this is the incognito chat, which is excluded from improving Claude regardless of that setting. One warning remains: if Anthropic's safety classifiers flag a conversation, it may still serve to detect harmful content, enforce policies, advance safety research, or improve Anthropic's internal trust and safety models.